`# Communicating clearly` is the heading of a block that Anthropic offers for the system prompt when Claude Fable 5.2 writes final reports or handoffs. It begins like this:

```text
# Communicating clearly
Write for an intelligent but low-context reader.
```

The block goes on to tell the model that this reader has seen none of its tool calls, reasoning, or opened files and may be arriving from other work. Anthropic intends it as a starting point. Tailor it to your readers and your product, and, if your use case calls for it, add guidance on length or request particular details.